Midpage Legal Research is a Claude marketplace plugin that lets Claude analyze US case law as well as search for it. Through the plugin, Claude can examine reasoning and retrieve supporting quotations, and those quotations come with links to the material they were taken from. A Midpage account is required.